**How to import memory from another AI service into Claude**

These steps apply to Claude's new memory experience on the web or Claude Desktop (Free, Pro, Max, Ultra, Team, and Enterprise plans).

1. In your current AI service, run the recommended export prompt, which is written to gather all of your context in one chat:

```
I'm moving to another service and need to export my data. List every memory you have stored about me, as well as any context you've learned about me from past conversations. Output everything in a single code block so I can easily copy it. Format each entry as: [date saved, if available] - memory content. Make sure to cover all of the following — preserve my words verbatim where possible: Instructions I've given you about how to respond (tone, format, style, 'always do X', 'never do Y'). Personal details: name, location, job, family, interests. Projects, goals, and recurring topics. Tools, languages, and frameworks I use. Preferences and corrections I've made to your behavior. Any other stored context not covered above. Do not summarize, group, or omit any entries. After the code block, confirm whether that is the complete set or if any remain.
```

2. In Claude, go to Settings > Your Claude and select "Import." If you have the older Settings layout, start from Settings > Memory. The flow that opens shows the same prompt and a text box for the results.

3. Paste the other service's output into the box and click "Add to memory." Claude pulls out the key information and saves it as individual memory entries, which you can review in the memory panel.

Your updated memory appears shortly after the import completes. Clicking "See what Claude learned about you" then begins a new conversation with the message "I updated my memory. What did you learn about me?"

Imports are experimental and under active development, so some imported memories may not be incorporated.